Priya has just started a deployment and keeps typing the same question into her Claude Code session every few minutes to see whether it finished. She would rather Claude checked on its own while she reads a design document.

Claude Code's session-scoped scheduled tasks do this. A scheduled task is a prompt that Claude re-runs automatically on an interval inside the current session, set up with the `/loop` command or the cron scheduling tools. Priya types:

```text
/loop 5m check the deploy
```

Claude then runs that prompt on a five-minute schedule while the session stays open. Polling a deployment is one of the jobs these tasks are meant for. Others are babysitting a pull request, checking back on a long-running build, and setting a one-time reminder to do something later in the same session.